**Q: We let GitHub Actions authenticate to our self-hosted Claude Managed Agents server, and an internal service validates agent tokens. What auth problems should I expect going from 0.17.0 to 0.20.0?**

There are two, and they apply to upgrades from 0.17.0 or any earlier release.

First, GitHub Actions is an issuer that other organizations share, as is Google. With a shared issuer, you need to restrict who receives a role. If you don't, the server may fail to start, or strangers may be able to sign in.

Second, your token-verifying service needs its rules updated for the new claims in agent tokens. Left as they are, a deny rule written against `sub` lets tokens pass.